# Worked example: an invoice extractor moves to Claude Opus 5.5

An invoice extraction job was written for an older Claude model. Its Claude API request sets `temperature`, caps reasoning with `budget_tokens`, and forces one tool through `tool_choice` of type `tool`. Pointed at `claude-opus-5-5`, it fails with a 400 for three separate reasons.

**Sampling.** Claude Opus 5.5 rejects `temperature`, `top_p` and `top_k`, as do Claude Opus 5.6, Claude Sonnet 5.6, Claude Opus 5, Fable 5/5.1/5.2, Opus 4.8 and Opus 4.7. The parameter is deleted.

**Thinking.** `budget_tokens` is refused by that same list of models and by Claude Haiku 5.5; `thinking: {type: "adaptive"}` is the general replacement. Switching thinking off is no escape. On Claude Opus 5.5, Claude Opus 5.6 and Claude Sonnet 5.6, both `budget_tokens` and `thinking: {type: "disabled"}` bring a 400 reading `"thinking.type.disabled" is not supported for this model`. The job omits `thinking` and steers depth with `output_config.effort`, which defaults to `medium`.

**Tool forcing.** The `any` and `tool` types of `tool_choice` return a 400 on Claude Opus 5.5 and 5.6, Claude Sonnet 5.5 and 5.6, Claude Fable 5.1 and 5.2, and Claude Mythos 5.1 and 5.2. The job switches to `auto` and names its tool in the prompt.

The corrected body, with the tool definition left out:

```json
{
  "model": "claude-opus-5-5",
  "max_tokens": 4096,
  "output_config": {"effort": "medium"},
  "tool_choice": {"type": "auto"},
  "messages": [
    {"role": "user", "content": "Call record_invoice with the totals from this invoice: ..."}
  ]
}
```

Adding `strict: true` for the `record_invoice` tool gives schema-valid arguments. Structured outputs are an alternative to the tool call.